At a small marketing agency, the team's habit is to keep credentials in a shared note that everyone can open. Tomás has just replaced a Claude API key he suspected was compromised, using the "Create key" button on the API keys page of the Claude Console (platform.claude.com/settings/keys), and he is about to paste the new value into that note.

Anthropic's guidance is to save a newly generated key somewhere secure, and it names a secrets management system as an example. That is a tool built for storing credentials such as API keys. A note the whole office can read is a poor fit for that advice, so Tomás puts the key in the agency's secrets manager instead. He also avoids keeping it in version control, which Anthropic warns against as well.